**What disabling auto-update means for Claude Desktop on 3P**

Disabling auto-update, done by setting `disableAutoUpdates` to `true`, moves the job of delivering Claude Desktop releases to the organization. In a third-party (3P) deployment, the IT team then distributes each new version itself, through its MDM (mobile device management) tool and on its own schedule. Leaving auto-update enabled is the recommended setup, because fixes reach users without IT intervention. Air-gapped environments are different: disabling auto-update is required for them. For the standard Linux package, the key doesn't stop updates, so Anthropic's apt repository has to be turned off.